**What are my options if Bedrock's data retention is off for our account and we have no zero-retention confirmation, but Claude Opus 5.6 is on the roadmap?**

As things stand, Amazon Bedrock rejects that account's requests to Claude Opus 5.6. Two paths are open. The first is to turn on 30-day retention: find the Claude Opus 5.6 card among AWS's Anthropic model cards and follow the instructions on it, after which prompts and responses for the model are retained. The second applies if you need zero data retention. In that case, remain on Claude Opus 5.5 until your AWS or Anthropic account team confirms your account for zero data retention.